# Cost buildup and setup amortization in the quote-build skill

The `quote-build` skill in Anthropic's Claude for Manufacturing plugin prices make-to-order jobs. Step 4 of its workflow builds the cost from six components: material with its scrap allowance, labor, machine and burden, setup, outside processing, and tooling.

No line stands without a citation. The accepted sources are standard cost, an actual purchase price with its purchase order (PO) and date, or the actual cost from a specific prior work order. Labor, machine and setup lines take their hours operation by operation from the hours ladder in Step 3, a ranking of four "rungs": current routing, closed-job actuals, the confirmed geometry estimate, and first principles. One hours rule for the whole job is not allowed.

Some sources are restricted while a required rate is unset. Standard cost may then appear only as a per-unit material basis labelled standard, never extended by job quantity. Prior sales may appear only as history, one line each with order, date, quantity and price. They are not multiplied by the requested quantity, headed "unit price," or offered as a guide. A request for "just a ballpark" or to "use a typical shop rate" is declined, and no rate is named.

Step 5 handles quantity breaks. Setup is one cost divided among more units, which the skill calls "the entire reason unit price drops with volume." Amortization is therefore recomputed at each quantity the customer asked for, and the setup contribution per unit is shown at each break.

That arithmetic needs setup and run hours held apart, at every break and on every rung. If a source offers only a lumped total, the skill states that the split is unknown and does not re-amortize the total. The break arithmetic uses the highest rung that carries a split.